**Q: In the S&P Global funding-digest skill, what happens when a company name has "Inc." on the end and the icon's title doesn't?**

A second pass handles it. The `findSimpleIcon` function in this skill (S&P Global plugin, anthropics/financial-services repository) loops over the `simple-icons` exports whose keys start with `si` and tries a case-insensitive exact match on `title`. If that fails, it strips a trailing AI, Inc., Corp. or Ltd. and compares again. It returns `null` when nothing matches.

```javascript
const si = require('simple-icons');

function findSimpleIcon(companyName) {
    // Try exact match first
    for (const [key, val] of Object.entries(si)) {
        if (!key.startsWith('si') || !val || !val.title) continue;
        if (val.title.toLowerCase() === companyName.toLowerCase()) return val;
    }
    // Try without common suffixes (AI, Inc., Corp.)
    const stripped = companyName.replace(/\s*(AI|Inc\.?|Corp\.?|Ltd\.?)$/i, '').trim();
    if (stripped !== companyName) {
        for (const [key, val] of Object.entries(si)) {
            if (!key.startsWith('si') || !val || !val.title) continue;
            if (val.title.toLowerCase() === stripped.toLowerCase()) return val;
        }
    }
    return null;
}
```